A Claude campus program, according to Anthropic, offers participants three benefits. The first is access to AI workshops led by the Anthropic team. The second is connecting with other students from around the world who see the potential for AI to expand human flourishing. The third is the chance to engage Anthropic teams on Claude features or product ideas, where an ambassador's input can influence Claude's development.